`/checkpoint`, `/keys`, `/inclusion`, `/consistency`, `/tile/{level}/{index}` and `/tile/entries/{index}` are the six paths that expose the Access Transparency transparency log, a beta feature of Anthropic's Compliance API. The log is an append-only, signed record of an organization's Access Transparency events. Each path is appended to the base URL `https://api.anthropic.com/v1/compliance/transparency_log/` and is called with `GET`. Since all six only read, none of them lets a customer remove or edit an entry. Endpoints and response shapes can change during the beta.